**Q: Which events need an SAE form, and who gets the form?**

According to Section 8.3.6 of the FDA clinical protocol template in Anthropic's clinical-trial-protocol skill, there are generally two ways an adverse event qualifies. Either the principal investigator (PI) or a Sub-investigator considers it serious, or it meets the definition of a serious adverse event (SAE) given in Section 8.3.2, Definition of Serious Adverse Events. An event that qualifies in either way must be submitted on an SAE form to the Data Coordinating Center (DCC), if one exists for the study. The template frames this as the general rule, and the DCC destination is conditional on the study having one.